A team planning how long it can keep a classification or routing pipeline on one model needs to know the earliest date on which that model could be retired. "Not sooner than October 7, 2027" is the commitment that applies to Claude Haiku 5.5. Anthropic lists such retirement commitments, along with each Claude model's lifecycle status, on its Model deprecations page.